**Preserving or losing a legacy encoding in Claude Code**

Deleting a legacy-encoded file and recreating it with the Write tool in Claude Code produces a UTF-8 file, and the original encoding doesn't survive. That route remains open even after Claude Code has refused a direct change to the file. To keep the encoding, Claude needs a shell command that preserves it; alternatively, Claude can ask you whether to convert the file to UTF-8 beforehand. Both suggestions come from the error that Edit, Write, and NotebookEdit return when they refuse a non-UTF-8 file.